Auction bids move by the minute, and a Go notifier for stamp collectors asks Claude to read the listing page. Worried about being handed a stored copy, the developer tacks a random number onto every address as a home-made fix.

The web fetch tool has a setting for exactly this. In the Anthropic Go SDK the tool's struct is `WebFetchTool20260318Param`, and setting its `UseCache` field to `anthropic.Bool(false)` makes the tool bypass the cache:

```go
fetch := anthropic.WebFetchTool20260318Param{
    UseCache: anthropic.Bool(false),
}
```

The value is written with the `anthropic.Bool` helper. `Name` and `Type` can stay unset, because they are `constant.*` types whose zero value marshals correctly. Like any Anthropic-defined tool, the struct is wrapped in a `ToolUnionParam` with the matching `Of*` field and placed in the request's `Tools:` slice.